**Code review: a shell script that sets defaults on many plugin marketplaces**

The script under review calls Update Plugin Marketplace in the Claude API's Plugins API, for a Claude Enterprise organization, once for each marketplace ID listed in `ids.txt`:

```bash
while read -r MARKETPLACE_ID; do
  curl https://api.anthropic.com/v1/organizations/plugin_marketplaces/$MARKETPLACE_ID \
      -H 'Content-Type: application/json' \
      -H "Authorization: Bearer $ANTHROPIC_API_KEY" \
      -d '{"default_installation_preference": "available"}'
done < ids.txt
```

**Missing version header.** The request sends neither `anthropic-beta: ce-plugins-2026-09-01` nor `anthropic-version`. The beta header is optional, but any request without it has to include `anthropic-version`. Add `-H 'anthropic-version: 2026-10-21'`.

**No pacing.** An organization gets 60 requests per minute for this method, and it shares them with all other Plugins API calls that create, change, or delete something. A long list sent at full speed can pass that limit.

**Unfiltered input.** The author said the list includes some members' personal marketplaces. Those cannot be updated with this method and will come back as 403, so remove them. Each remaining line should be a marketplace ID with the `marketplace_` prefix, in the form `marketplace_01HxQ3v9KpZ2mTn8RwLc4Ys7`.

The revised loop adds the header and pauses between calls to leave room for other writes:

```bash
while read -r MARKETPLACE_ID; do
  curl https://api.anthropic.com/v1/organizations/plugin_marketplaces/$MARKETPLACE_ID \
      -H 'Content-Type: application/json' \
      -H 'anthropic-version: 2026-10-21' \
      -H "Authorization: Bearer $ANTHROPIC_API_KEY" \
      -d '{"default_installation_preference": "available"}'
  sleep 2
done < ids.txt
```